**Two settings with special write rules: `reply_mode` and `environment_id`**

Of the six settings in the Claude Tag API (beta, Claude Enterprise organizations only), two have rules that depend on what a level already holds. `reply_mode` controls how Claude takes part in a Slack channel. `environment_id` chooses where sessions run: an environment (`env_`) or a self-hosted runner pool (`ccpool_`). Some pools are *restricted*, meaning only some members may use them, and an organization owner moves a channel or workspace onto or off such a pool in claude.ai.

| Action | `reply_mode` | `environment_id` |
| --- | --- | --- |
| Clear it | `null` on a channel that stores a mode returns `400`; on a workspace or a channel with no stored mode it changes nothing | On a level that's on a restricted pool, `400` with `runner_pool_restricted` |
| Write back the stored value | `always_awake` or `thread` isn't refused for availability when the channel already stores it | Resending the restricted pool's ID to the level that stores it leaves the environment unchanged |
| Write a new value | `always_awake` or `thread` returns `400` where that mode isn't available | A pool open to every member is allowed; a restricted pool returns `400` with `runner_pool_restricted` |

The way back differs too. For reply mode, the API offers a route: store `{"type": "automatic"}` to restore Claude's default behavior. For a level on a restricted pool, it doesn't: any change of environment is refused, including a move to a pool that everyone may use.

Reads treat restricted pools normally and return the `ccpool_` ID. When a refused request also set the channel up, its `error_code` is `slack_channel_set_up_settings_refused`.